A privacy program manager at a subscription software company gets three messages asking about personal data: one from inside a logged-in account, one from an email address on file, and one demanding that an account be erased. She wants to know how much proof each sender owes her.

The dsar-response skill, in the privacy-legal plugin of Anthropic's claude-for-legal repository, treats this as Step 2 of handling a Data Subject Access Request (DSAR). It verifies identity by the method set in the team's practice configuration, `~/.claude/plugins/config/claude-for-legal/privacy-legal/CLAUDE.md`, and names three common approaches. A request from within an authenticated session confirms identity. A request from an email on file is usually sufficient for low-risk requests. High-value accounts and deletion requests call for additional verification, such as a challenge question, phone verification or an ID document, so the erasure request gets that extra check.